Who decides how much thinking goes into an answer from Claude Fable 5.2, Opus 5.6, Sonnet 5.6 or Haiku 5.5? The model does, guided by an effort level. On the Claude API that level defaults to `medium` for three of them and to `high` for Fable 5.2, and setting the effort parameter explicitly changes it. This model-driven approach is called adaptive thinking. It is always on for Fable 5.2, Opus 5.6 and Sonnet 5.6, whereas Haiku 5.5 supports it without the always-on label.